**Where to run a bot that joins Zoom meetings**

A bot that joins Zoom meetings as a participant is a headless application, so a headless, server-side platform suits it. Windows can host one and so can macOS, though the Zoom plugin's meeting-bots guide says neither is the typical choice. Of the three operating systems compared in that guide, which belongs to the partner-built Zoom plugin for Claude, only Linux is marked as recommended.